**Auditing a memory after it has been deleted**

Deleting a memory from a Claude Managed Agents memory store (beta cross-session storage) removes the live entry without erasing the record of its changes. An audit can still cover that memory for as long as the records are retained; past ones might be removed after 30 days. This works because the records, called memory versions and carrying `memver_...` IDs, are attached to the store as a whole instead of to any single memory.